A bookkeeper for an apparel brand is closing out the week and wants to know where several customer send-backs stand: whether the money has gone out, whether the package is still in transit, which items came back, and how each case ended.

The AfterShip Post-Purchase plugin for Claude covers these questions. It lets users review return and RMA details in conversation with Claude, drawing on their connected AfterShip data. The details it lists are refund progress, shipping status, returned items, and outcomes. That set matches the bookkeeper's four questions one for one. After the brand's AfterShip data is connected, the bookkeeper can ask Claude about a particular return and read back its refund progress, its shipping status, the items returned, and the outcome.